**When do I stop requesting pages from Compliance API directory endpoints?**

*Also, can I decode the token and compute the next one myself?*

Don't alter the token. Directory endpoints such as List organizations and List organization users return `has_more` and `next_page`. While `has_more` is `true`, send the `next_page` value back exactly as received in the `page` query parameter:

```bash
curl --fail-with-body -sS -G \
  "https://api.anthropic.com/v1/compliance/organizations" \
  -H "x-api-key: $ANTHROPIC_COMPLIANCE_ACCESS_KEY" \
  -H "anthropic-version: 2026-10-21" \
  --data-urlencode "page=$NEXT_PAGE"
```

Here `$NEXT_PAGE` holds the token from the previous response. You are finished when a response shows `"has_more": false` and `"next_page": null`. The Activity Feed, also part of the Compliance API, pages with `before_id` and `after_id` cursors, which the directory endpoints do not use.